Section 7.1, Discontinuation of Study Intervention, in the NIH/FDA clinical trial protocol template of Anthropic's clinical-trial-protocol skill, asks for the criteria for discontinuing the intervention, such as halting rules, including any monitoring tests and their associated clinical decision points. Authors also give reasons for temporary discontinuation, for example the type and quantity of adverse events, and clearly state its length if applicable. Two further items are required: the data collected at the time of discontinuation and the approaches for restarting or rechallenging with the intervention.